Chains of replies or subfolders are often modeled with a schema that refers to itself, and the Claude API refuses such a schema with `Circular $ref detected` when the tool is enabled for programmatic tool calling (calls from Claude's code, `code_execution_20260120` or later). The cycle has to go. One option swaps the recursive property for `{"type": "object"}` and explains its shape in a `description`. The other writes out a set number of levels and covers further nesting in the innermost `description`, which is called unrolling the recursion to a fixed depth:

```json
{
  "type": "object",
  "properties": {
    "text": { "type": "string" },
    "reply": {
      "type": "object",
      "description": "May also hold a reply object of this shape, nested further.",
      "properties": { "text": { "type": "string" } }
    }
  }
}
```